Support tickets keep reaching Ingrid with the same vague log line: something was not found. Her team's Model Context Protocol (MCP) server receives many requests, and the error never says which address failed.

The fix is the `data` field of the JSON-RPC error. SEP-2164, a Final MCP proposal created on 2026-01-28, says that in a resource-not-found error this field SHOULD include the `uri` that could not be found. The wording is SHOULD, whereas the `-32602` (Invalid Params) code itself is a MUST. Ingrid's team adds the failing address to the error object:

```json
{
  "code": -32602,
  "message": "Resource not found",
  "data": {
    "uri": "file:///nonexistent.txt"
  }
}
```

The error now identifies the missing resource. SEP-2164 is a historical record, so the current MCP specification has the final say on requirements.